**Q: Plan: write a tight AWS organization policy exception, run Test setup, and treat a pass as proof that we're covered. Sound reasonable for Enterprise Frontier Safeguards on S3?**

Two caveats apply to customer-owned storage on Amazon S3 in Enterprise Frontier Safeguards (beta).

First, the narrow route is unconfirmed. An exception allowing `sts:AssumeRole` and `sts:SetSourceIdentity` from Anthropic's IAM roles whose names start with `anthropic-storage-broker-` or `anthropic-review-broker-` should be enough, but Anthropic has seen **Test setup** pass only with the account-wide exception.

Second, a pass is partial proof. **Test setup**, the check in the Claude Console's **Connect storage** dialog, never tries the setup's `review` role. A passing test therefore doesn't show that your exception covers `anthropic-review-broker-`, so confirm that prefix in the policy yourself.